"Let Claude work across apps" is the organization-level switch for cross-app work in the Claude for Microsoft 365 add-ins, where Claude reads from one of Excel, PowerPoint, Word, or Outlook and edits in another. Owners of Team and Enterprise organizations use it to control whether members can access the capability. It is found under Organization settings, Products, Office Agents, and can be turned on or off there.